**A real key in any plugin file blocks submission**

Leaving a real credential anywhere in a plugin stops it from being submitted to the Claude plugin directory, and README text or sample code is no exception. When the credential sits in the headers of an MCP server, the report calls it **Secret in MCP headers**. To clear the block, remove the value, write `${user_config.KEY}` where it is needed, and request it in `plugin.json` through a `userConfig` entry marked `sensitive: true`.